**Decision guide: Does the Justworks Official MCP Server cover your subject?**

Listed in the Claude marketplace, the Justworks Official MCP Server links a Justworks account with Claude and opens company, employee, payroll and time data there. Its tools are the named operations on the listing. This guide sorts the company, employee and time tools by subject.

**If the subject is the company or the account,** look to `get_company` and `get_company_business_info`. The same group contains `list_subscriptions`, `get_session` and `list_company_custom_fields`.

**If the subject is a person or the team,** the member tools are the place to start. `list_members` and `get_member_by_id` name members collectively and individually, and `invite_member` names an invitation. Health enrollments have their own tool, `list_health_enrollments`.

**If the subject is custom fields,** two similar names sit in different groups. `list_company_custom_fields` refers to the company's fields, whereas `list_custom_field_values_by_member_id` refers to values by member ID.

**If the subject is time off,** choose among five tools according to the object:

- Policies: `list_time_off_policies`
- Requests: `list_time_off_requests` and `review_time_off_request_by_id`
- Balances reports: `create_time_off_balances_report` and `get_time_off_balances_report_by_id`

**If the subject is payroll or deductions,** the server has further tools for payrolls, paystubs, fees, deductions and deduction types, which bring its total to 24.